"Which IP ranges should I allow for Anthropic?" asks the network engineer at a freight-tracking startup. The project that will hold Claude's safety records sits inside a Google Cloud service perimeter, and the company also uses address filtering and deny rules.

For customer-owned storage, the Enterprise Frontier Safeguards (EFS, in beta) feature that keeps Sealed Safety Data in the customer's own bucket, the requirement is stated in terms of accounts. A VPC Service Controls perimeter needs an ingress rule that admits Anthropic's accounts to `storage.googleapis.com`, and the rule must accept them from any source. Those accounts are the EFS service accounts at `anthropic-storage-us.iam.gserviceaccount.com`, such as `anthropic-efs-ingest` and `anthropic-efs-read`.

Two other controls need checking as well. Neither IP filtering nor an IAM deny policy may reach Anthropic's accounts. The engineer confirms all of this while reviewing organization policies, before creating and testing the bucket.